For a list of the endpoints in Zoom's Healthcare product area, the partner-built Zoom plugin for Claude carries an inventory that, by its own description, is authoritative and mirrors the OpenAPI document Zoom publishes on its official API Hub. The plugin, which helps plan, build and debug Zoom integrations, lives in Anthropic's knowledge-work-plugins repository on GitHub. Within the plugin's rest-api skill, that inventory is the file `skills/rest-api/references/healthcare.md`.